**Q: The TypeScript compiler complains when I loop over the tool response's `content` to add caching. What checks am I supposed to have in place first?**

Two guards, combined in one condition. With the Claude TypeScript SDK's tool runner (beta), you only request tool results when the turn ended in `tool_use`, so the variable can be `null`. You also rule out `content` being a string before iterating it as blocks:

```typescript
for await (const message of runner) {
  const toolResultMessage =
    message.stop_reason === "tool_use" ? await runner.generateToolResponse() : null;

  if (toolResultMessage && typeof toolResultMessage.content !== "string") {
    for (const block of toolResultMessage.content) {
      if (block.type === "tool_result") {
        block.cache_control = { type: "ephemeral" };
      }
    }
  }
}
```

Setting `cache_control` in place on each `tool_result` block enables prompt caching for it, and the runner appends the modified result without any further call from you.